Priya leads a warehouse shift and has three pieces of paperwork due this month: an account of her own year, a write-up of a forklift operator named Dan, and a summary of her team for the meeting where proposed ratings are discussed. She wants to know how to ask for each one.

The `/performance-review` command in Anthropic's human-resources plugin has a mode for each document:

```
/performance-review self-assessment       # Generate self-assessment template
/performance-review manager [employee]    # Manager review template for a specific person
/performance-review calibration           # Calibration prep document
```

For her own year Priya uses `self-assessment`. For Dan she uses `manager` and puts his name in place of `[employee]`. For the ratings meeting she uses `calibration`. If she specifies no mode at all, the skill tells Claude to ask what type of review she needs.